**How to hand over a finished connector under the Claude for Manufacturing custom-connector skill**

Anthropic's Claude for Manufacturing plugin includes a custom-connector skill for linking a plant's systems to the plugin's other skills. When a connector works, the skill directs Claude to record what was built in concrete terms, not as a general capability claim, and to explain how it will break. The steps are as follows.

1. **List what it reaches.** Name the specific entities and fields. A label such as "NetSuite data" is too general to count.
2. **List what it cannot do.** The skill ranks this boundary as equal in importance to the capability, since a downstream skill has to know which things it must ask for somewhere else.
3. **Describe the refresh.** State whether the data is real-time, polled at an interval or delivered on an export cadence, and spell out the consequence for anything time-sensitive that reads it.
4. **Name the skills it unblocks.** Identify them individually, so that the person who requested the connector can see the actual payoff.
5. **State the failure mode before the handover.** The skill sorts connectors into numbered tiers, and its failure table gives the characteristic ways of breaking for tiers 1 to 5 and 7. Claude states the one for the tier that was built, while the customer is still listening. With a tier 5 connector, for instance, the warning covers task limits on the plan tier and a per-task cost that grows with volume nobody budgeted for.
6. **Name who fixes it.** A failure mode without an owner draws no response until a downstream skill reports something wrong and someone traces the problem back to the connector.